An infrastructure engineer, Oluwaseun, is reviewing a plan to put a chat assistant on a company server. The developers adapted it from a demo and kept the agent inside the same service as the web backend. It bothers him that something able to run shell commands would sit right next to the rest of the application.

His concern matches the first production consideration for the Simple Chat App, the demo in anthropics/claude-agent-sdk-demos that pairs the Claude Agent SDK with a React frontend and an Express backend. For production use, the Agent SDK should be moved into a separate container or service. The reason is the agent's reach: it has access to tools like Bash, file system operations and web requests. Running the SDK apart from the rest of the app provides better security isolation, so Oluwaseun can ask the team to split it out before deployment.